# Monitoring specification: signals for a programmatic tool calling workload

This specification covers a service that uses programmatic tool calling on the Claude API, in which Claude's code calls client tools from a code execution container. The service runs `claude-opus-5-6` with the code execution tool `code_execution_20260120`, the earliest version that supports the feature.

**Signal 1: completed runs.** Once all tool calls have answers and the code finishes, the response contains a `code_execution_tool_result` block. Inside it, a `code_execution_result` has the fields `stdout`, `stderr`, `return_code` and `content`. A clean run shows the script's printed text in `stdout`, an empty `stderr`, and `return_code` 0.

**Signal 2: expired tool calls.** A pending call waits about 4 minutes for its `tool_result`. Past that point a `TimeoutError` is raised within the running code, and the block can look like this:

```json
{
  "type": "code_execution_result",
  "stdout": "",
  "stderr": "TimeoutError: Calling tool ['query_database'] timed out (no response after 270s).",
  "return_code": 0,
  "content": []
}
```

The `return_code` here is 0, as in the clean run, so the monitor must search `stderr` for `TimeoutError`. Supported models such as `claude-opus-5-6` receive this error and typically retry the call, so a repeat request for the same tool may follow. The remedies are on the application side: enforce timeouts on tool execution, and consider dividing long operations into smaller chunks.

**Signal 3: bad code execution parameters.** `invalid_tool_input` is reported as the `error_code` of a `code_execution_tool_result` error block within the response. It means that invalid parameters were passed to the code execution tool.

**Signal 4: rejected requests.** When `tool_choice` names a tool that lacks `"direct"` in `allowed_callers` (the list of permitted callers), the result is an HTTP 400 error response of type `invalid_request_error`. Count this one at the HTTP layer.